**Depth, breadth and ceiling: three controls on a Claude agentic loop**

An agentic loop is a run of Messages API requests in which Claude reasons, calls tools and reads their results. Three settings shape how many tokens such a loop consumes, and each answers a different question.

*Effort*, set in `output_config.effort`, governs depth: how thoroughly the model reasons about each step. A *task budget*, set in `output_config.task_budget` (beta, header `task-budgets-2026-03-13`), governs breadth: how much total work gets done across the loop. These two complement each other, so both can appear in one request.

The third setting, `max_tokens`, is orthogonal to the task budget. It is a hard cap on the tokens generated in one request, whereas the task budget is an advisory cap over what may be many requests. No ordering rule links the two numbers: `max_tokens` may be larger or smaller than the budget's `total`.

The word "advisory" matters. A supported model such as Claude Opus 5.6 sees a countdown and paces itself, but it might sometimes go over when it is midway through an action that is less disruptive to complete than to abandon.

Thinking also draws on the budget. With adaptive thinking, in which Claude determines when and how much to think, thinking tokens count toward the task budget. On Claude Opus 5.6 and other supported models, adaptive thinking therefore scales down as the remaining budget shrinks.